**Decision guide: does a Zoom bot on Linux need media injection?**

The Zoom plugin is a partner-built Claude plugin in Anthropic's `knowledge-work-plugins` GitHub repository, made for planning, building and debugging Zoom integrations. Among its Video SDK material for Linux is an example titled "Virtual Audio/Video (Injection) (Linux)". Injection here means that a bot participant puts its own media into the session, and that media is either generated or prerecorded.

Two questions settle whether the pattern fits a project:

1. Will the bot play a pre-recorded clip into the session? The example names this as a case for injection.
2. Will the bot generate audio or video programmatically? This is the example's other named case.

A yes to either question points to injection. The example states the rule in one sentence: "Use this pattern when your bot needs to inject generated or prerecorded media into the session."

The plugin also has slash workflows, implemented as skills under `skills/`, for decisions that surround this one:

- A developer who has only an app idea can begin with `/start`, which routes to the right Zoom product and build path.
- Someone who already knows that a bot is the goal can use `/build-zoom-bot`, which covers bots, recorders and real-time meeting processors.
- When the open question is authentication, `/setup-zoom-oauth` helps choose the auth model, scopes and redirect flow for a Zoom app.
- For an embedded or managed Zoom meeting flow, the workflow is `/build-zoom-meeting-app`.